**Two flagging instructions for controls drafts**

Two short instructions make a Claude Cowork controls-documentation draft easier to act on. "Flag any step where a control looks missing" has Claude surface control gaps during documentation, at a point when they are still easy to fix. "Flag anything you're not confident about" has Claude mark its own uncertainty, so the person reviewing the draft knows where to look first.